Handing over a codebase is going badly at a veterinary-clinic scheduling company. The new developer knows that each clinic has its own record with Anthropic, but she can't tell what she may do with those records or what she needs in order to touch them.

The records are Claude Platform user profiles, one created per end customer. After creation, three management tasks are available. She can check whether Anthropic has restricted or banned a profile, update it when the clinic's details change, and delete it when the clinic leaves or asks to have its data erased.

Each task needs two things from the previous owner. One is the profile's ID, which starts with `uprof_` and should have been stored at creation. The other is credentials for the organization that created the profile, specifically the ones used to create it.